**I assume Optilogic in Claude is only useful to people who build optimization models. True?**

No. Modelers are one of several groups that Optilogic's Claude Marketplace listing names under "Best for." The full set is S&OP/IBP leaders (sales and operations planning, and integrated business planning), network design teams, transportation teams, supply chain modelers and analysts, operational planners, and executives. The listing describes those executives as people who want a straight answer to a "what if" question without needing modeling expertise. By Optilogic's account, then, the intended users range from specialists who work on supply chain models to leaders who have no modeling background.